Switching the unified experience off for a custom role ahead of time doesn't keep that role unselected when the feature is enabled for a Claude Enterprise organization. If the role has both Chat and code execution, it shows up already selected in the list that opens, and the Owner or Primary Owner has to clear it before confirming. A role missing either capability appears grayed out and unselected. This list appears when turning on Chat and Cowork unified.